The Claude Sonnet 5.6 migration checklist is the step to complete before replacing Claude Sonnet 5.5 with Claude Sonnet 5.6 (`claude-sonnet-5-6`). Anthropic warned on December 21, 2026, that code written for Claude Sonnet 5.5 can break on the new model, and it gave two examples. One is code that turns thinking off, since thinking is always on for Claude Sonnet 5.6. The other is code that edits a conversation's system prompt, tools, or earlier messages.